Three routes exist for storing a new plugin version, set by owner and marketplace type. Git-synchronized marketplace: edit the repository and await a synchronization, which a marketplace manager can launch in claude.ai but the API cannot. Member-owned plugin in a `manual` marketplace: the owner does it in claude.ai, with no API upload possible. Organization-owned plugin in a `manual` marketplace: content scanning can take an unpinned plugin away from members after an upload, and this is the route that uses a version upload through the Claude Plugins API.